A dynamic workflow, a JavaScript orchestration script that Claude writes and the Claude Code runtime executes, is triggered from the Python Claude Agent SDK (`claude-agent-sdk` 0.2.90 or later) with two things. First, the `Workflow` tool is allowed by listing it in `allowed_tools`. Second, the prompt asks for a workflow in plain words, using a phrase such as "use a workflow to…". An example prompt:

```
Use a workflow to fact-check investor_update.md against the files in sources/.
```